**How a scheduled deployment works**

A scheduled deployment, in Claude Managed Agents, runs an agent on a cron schedule, meaning a timetable of recurring run times. Each time the schedule fires, the agent starts a new session and completes its task. Because the deployment triggers the runs, the developer has no scheduler to build or host. Anthropic introduced the feature in public beta on June 9, 2026.